Skills in Claude for Financial Services are authored in the vertical plugins and copied into the agents that bundle them, so a copy can drift from its vertical source. One script fails when that happens, and it also lints each manifest and confirms that cross-file references resolve. Contributors to Anthropic's anthropics/financial-services repository are asked to run it ahead of a push:

```bash
python3 scripts/check.py
```